Yuki, a C# developer, has written a filter that validates agent tool calls, and she wants to discuss the design live with people standardizing this kind of thing for the Model Context Protocol (MCP). Her manager asks how much calendar time following the meetings would take.

The MCP Interceptors Working Group is the group concerned. It works on interceptors, the planned MCP primitive made up of validators that return pass/fail decisions and mutators that transform context payloads. Its charter of 2026-04-21 lists one meeting, the Working Session, which is held biweekly and lasts 60 minutes. The session's purpose is technical discussion and proposal review, which suits a design conversation like Yuki's. She can tell her manager that it is a biweekly one-hour meeting. Meeting logistics and scheduling are decided autonomously by the working group's Leads.